**Q: If I run `/ip-legal:infringement-triage` on a trademark dispute, it ends by telling me whether the other side infringes, right?**

No. The infringement-triage skill in the ip-legal plugin of Anthropic's claude-for-legal repository never concludes. Its trademark mode produces three things. The first is a factors table showing what cuts each way. The second is a conclusion line stating that the triage is "not a finding." The third is a routing suggestion matched to the enforcement posture in your practice profile, the configuration file written by the plugin's cold-start interview, where the posture is aggressive, measured or conservative. Whether there is infringement is left for an attorney to decide.